Every morning Tomás, a mobile developer, spends the minutes before the team call trying to remember what he did yesterday. He usually ends up saying something vague and recalls the important item after the call ends.

The Engineering plugin for Claude Cowork includes a skill for exactly this chore. `/standup` generates a standup update from recent activity, so the status report starts from what actually happened. Tomás adds the Engineering plugin and runs `/standup` before the meeting. The plugin works with a team's existing tools or standalone. It also ships with `/incident-response`, a separate skill that handles triage, communication, and the postmortem when something breaks, so the one plugin serves both his daily update and his occasional on-call week.